Someone who has called Claude through Vertex AI for a while may notice that newer material uses another title for the same service. The Google-operated offering, which sits inside Google Cloud's Agent Platform, is now called "Claude Models on Google Cloud (Google managed)". Only the words in parentheses separate that title from a different product, in which Anthropic is the operator and a Google Cloud project is the way in: Claude Models on Google Cloud (Anthropic managed).